**I've heard that the initiating-coverage skill only describes its must-have charts in words and leaves the code to you. Is that right?**

No, it supplies working Python. Task 4 (Chart Generation) of the initiating-coverage skill, in the equity-research plugin of Anthropic's anthropics/financial-services repository, has a step called "Create Mandatory Charts" (Step 3) with a function for each mandatory chart. Among them are revenue by product as a stacked area chart (chart_03), revenue by geography as a stacked bar chart (chart_04), and discounted cash flow (DCF) sensitivity as a heatmap (chart_28). The functions for those three are named `create_revenue_by_product_chart()`, `create_revenue_by_geography_chart()` and `create_dcf_sensitivity_heatmap()`, and each is called right after it is defined.